**Q: I'm new to Claude Managed Agents. If I define my own tool, does Anthropic host and run the code for it?**

No. A custom tool in Claude Managed Agents is executed by your application. When the agent wants to use it, the session emits an `agent.custom_tool_use` event that carries the tool's inputs. Your client reads the event, checks its `evaluated_permission` field, runs the tool if the call is allowed, and sends the output back in a `user.custom_tool_result` event.

The session continues once every blocking call has been resolved. With async tools the timing differs, because the session can stay in the `running` state while a call is outstanding. If you use async tools, don't assume that the session always pauses while your code works.